An oncology researcher wants to see how gene activity might differ between cancerous and healthy lung, and a colleague down the hall has a similar question about switching off one gene. Both can put their question to Claude through the Synthesize Bio plugin by describing the experiment in words. The researcher could write "tumor vs normal lung tissue", and the colleague could write "KRAS knockout vs control"; these are the two examples that Synthesize Bio gives in its Claude marketplace listing. According to that listing, the platform then generates realistic human expression profiles for the experiment described. The profiles come from the company's Gene Expression Model, abbreviated GEM. The description of the profiles as realistic is Synthesize Bio's own claim, and the company offers more about GEM at https://www.synthesize.bio/.